**Q: Some of my Claude Code `permission_mode_changed` events have no `trigger`. Broken exporter?**

A missing `trigger` is expected for some changes, such as when the SDK sets the permission mode through `setPermissionMode()`. Write queries so they tolerate its absence.

Claude Code's OpenTelemetry event `claude_code.permission_mode_changed` describes a change with three attributes:

- `from_mode` is the previous permission mode, for example `"default"`, `"plan"`, `"acceptEdits"`, `"auto"`, or `"bypassPermissions"`.
- `to_mode` is the new permission mode.
- `trigger` is what caused the change, for example `"shift_tab"`, `"exit_plan_mode"`, or `"auto_gate_denied"`.

The event also carries the standard attributes, `event.name` set to `"permission_mode_changed"`, an ISO 8601 `event.timestamp`, and `event.sequence`, a per-process counter for ordering events.